Exponential backoff has run for two days on one task in an agricultural cooperative's housekeeping service. The task deletes an outdated Claude project in the new projects experience through the Compliance API, and each attempt returns a 403 `permission_error` with `organization_compliance_restricted` in `error.details.error_code`.

The code means that one of the organizations the key reaches has compliance settings that do not allow this kind of project to be deleted through the Compliance API. The request therefore cannot tell whether the project exists, and it deletes nothing. The key's scopes are not the cause.

The service should stop retrying when it sees this code and pass the task to a person. If the cooperative needs the content deleted, that person contacts its Anthropic representative. The same response can also follow an earlier call that already deleted the project.